**Added `pricing:` to gateway.yaml and the Claude apps gateway won't start. Why?**

Check the version first. The `pricing` block, which sets the rates the spend meter charges, requires Claude Code v2.1.227 or later on the gateway server. Earlier versions don't know the key and reject it at boot.

The block has a second prerequisite. Your `gateway.yaml` needs an `admin:` block, the section that turns on the spend-limit API and per-developer enforcement. From v2.1.268 on the server, a `managed:` block with at least one policy meets the requirement instead. On versions from v2.1.227 up to but not including v2.1.268, only the `admin:` block satisfies it.